A developer key is the credential that an LLM gateway issues to one person who uses Claude Code through it. An administrator rolling out the gateway creates a separate key for each developer, which lets the organization attribute usage to a specific person and offboard developers one at a time. One case differs: if developers will sign in with their company accounts, the administrator issues a single key and uses it to test the gateway.